Downloading Claude's output or copying it by hand into Apple Notes is unnecessary once the right connector is in place. With the Claude desktop app installed on a Mac, the path to follow is Settings > Connectors > Browse connectors > Desktop extensions. The entry to connect in that list is "Read and Write Apple Notes", the desktop extension that gives Claude the ability to save notes directly.